**I use lots of subagents in Claude Code and don't care about the progress summaries. If I disable them, it just hides the text and the requests still go out, right?**

No, the switch stops both. Setting `CLAUDE_CODE_DISABLE_AGENT_PROGRESS_SUMMARIES` to `1` turns off subagent progress summaries and also the requests that write them.

```bash
CLAUDE_CODE_DISABLE_AGENT_PROGRESS_SUMMARIES=1 claude
```

The variable is older than its changelog entry. Claude Code listed it under version 2.1.323, with a note that it had been available since 2.1.318 and a reference to the issue anthropics/claude-code#86879. You can therefore use it on 2.1.318 and do not need 2.1.323 for it.